An e-scooter company runs a dispatch agent on Claude Opus 5.6 that looks up battery levels vehicle by vehicle through tools. Midway through one long run of lookups, the code appends an empty system message that sets effort to `low`. The remaining lookups still run at the earlier level, and the developer suspects a bug.

This is how per-message effort, a beta Claude API feature enabled by the `mid-conversation-output-config-2026-07-01` header, is defined. A new level begins only at a `user` turn with new input. The turns that return tool output have the `user` role, but a turn that holds only `tool_result` blocks doesn't count as new input. The pending level skips those turns and starts when the dispatcher next types a message. To run the lookups themselves at `low`, the system message can go directly after the dispatcher's request that sets them off.